**My understanding is that the EDR sensor in Claude Cowork's VM only reports what it finds and won't stop anything. Correct?**

That's correct. In the beta that Anthropic announced on November 2, 2026, an endpoint detection and response (EDR) sensor can run inside the virtual machine where Claude Cowork runs code on the user's computer. The sensor reports the activity it detects to the tools your security team already uses, so detections arrive in a familiar place. It doesn't block that activity. A team that deploys the sensor in Claude Cowork's virtual machine should count on it for visibility into what happens there, and should not plan on it halting an action it has detected.